Two branches of a hiking-trail recommender get merged. One added a function that returns Google access tokens, and the other added a Google credentials object. Both now reach the Python client for Claude Models on Google Cloud (Anthropic managed), the Claude API accessed through a Google Cloud project:

```python
from anthropic import AnthropicGoogleCloud

client = AnthropicGoogleCloud(
    token_provider=fetch_token,   # your function returning an access token
    credentials=google_creds,     # your Google credentials object
)
```

Here `fetch_token` supplies the token. The SDK client looks for credentials in a fixed order and stops at the first one it finds: a token provider, then a Google credentials object, then Application Default Credentials (ADC).

To use `google_creds`, remove `token_provider`. With both arguments removed, as in `AnthropicGoogleCloud()`, the client falls back to ADC and uses whichever source ADC finds, such as a local `gcloud auth application-default login` or an attached service account.